Revision mismatch is the first of two hard stops, or blocking conditions, in the `supplier-quote-request` skill of the Claude for Manufacturing plugin. The rule compares two records for a part: the revision held in the plant's document library and the revision on the item master in its ERP (enterprise resource planning) system. They must match. The skill's instruction to Claude for the case where they differ is short: "When they disagree, stop."